**Q: Example of an Agent Skills catalog in XML?**

The catalog is the list that tells the model which Agent Skills are available before it loads any of them. In XML, wrap everything in `<available_skills>` and add one `<skill>` element per skill, each holding the `name`, the `description` and the `location` (the path to its `SKILL.md` file):

```xml
<available_skills>
  <skill>
    <name>pdf-processing</name>
    <description>Extract PDF text, fill forms, merge files. Use when handling PDFs.</description>
    <location>/home/user/.agents/skills/pdf-processing/SKILL.md</location>
  </skill>
</available_skills>
```

A second skill, such as `data-analysis`, gets its own `<skill>` element beside the first. XML is one option among several, since JSON or a bulleted list works too.